**One request, many events**

A server that receives many small messages from Claude for a single user question has not made many API calls. It made one request, and Claude answered in stages: first an immediate acknowledgment that the request was received and text generation is beginning, then a sequence of events, each delivering a fragment of the reply. The server can pass those fragments along to its client application as they come in. This staged delivery is how Claude behaves when response streaming is enabled.